Separating research, planning and implementation into discrete sessions is the first Claude Code best practice from YC founders in Anthropic's November 2025 article. Ambral's Jack Stettner put it this way: "Don't make Claude do research while it's trying to plan, while it's trying to implement. Use discrete prompts and make those into discrete steps." In practice, a developer starts a new Claude Code session for each major phase and passes forward only the distilled conclusions. The article says this prevents context contamination and lets each phase focus on its core objective.